**Is the monday.com plugin for Claude Cowork an official one, or did somebody in the community build it?**

It is the official one. The marketplace listing describes it as "The official monday.com plugin for Claude Cowork," and the plugin is simply named monday.com. You can find it in the Claude plugin marketplace at claude.com/marketplace/plugins/monday-com. Claude Cowork is the product it is built for, and its stated purpose is to bring your monday.com work into your Cowork conversations, so that you can handle that work by asking in plain language.